Every procedure for replacing a Claude Enterprise MCP tunnel's certificate authority (CA) has the same prerequisites:

* A terminal with OpenSSL 3 and access to each install
* The chart version and digest for `helm upgrade`, taken from your records, or a recovered digest
* An Owner, meaning the Owner or Primary Owner role
* Room on the tunnel for one more CA

The Owner reaches the tunnel's page through **Organization settings > Tunnels** in claude.ai.